`AnthropicGoogleCloudClient` (C#), `Anthropic\GoogleCloud\Client` (PHP) and `Anthropic::GoogleCloudClient` (Ruby) are Anthropic SDK clients for Claude Models on Google Cloud (Anthropic managed), where Anthropic operates the Claude API. Each of these three SDKs has a second client for Claude Models on Google Cloud (Google managed), where Google operates Claude models on Agent Platform:

```text
C#:   AnthropicVertexClient
PHP:  Anthropic\Vertex\Client
Ruby: Anthropic::VertexClient
```